**When an agent in Clinical Trial Forecast wants a paper it doesn't have, does the request get sent off to someone?**

It does not get sent anywhere. In the Clinical Trial Forecast skill, from the anthropics/life-sciences repository, a helper agent records paper requests in the `paper_requests` field, as the prompts instruct. The run then lists those requests in its closing note instead of sending them on. To see which papers were requested, read the closing note at the end of the run. The skill works from source files that you supply yourself, such as papers, protocols, analysis plans and regulatory reviews.